**Building a lookup table of Bundle refusals for the Claude Tag API. How many codes should be in it?**

Four, and every one has HTTP status `400`:

- `bundle_on_call`: the Bundle belongs to your organization's on-call setup.
- `bundle_attachment_not_supported`: the Bundle has an attachment that the API can't edit.
- `cmek_operation_unsupported`: your organization uses customer-managed encryption keys (CMEK).
- `cmek_not_ruled_out`: your organization may use CMEK.

They come from requests that change a Bundle's instructions, repositories, plugins, credentials, or domain entries. The status is shared, so key your table on `error.details.error_code`. Repository and plugin errors are separate groups that also use `400`. The Claude Tag API is in beta for Claude Enterprise organizations only, so keep a fallback that handles an unlisted code by its HTTP status.